Reference material can be in place before the first Claude Managed Agents session ever touches a memory store, the beta collection of documents that persists across sessions. You may leave a new store unseeded, but to fill it ahead of time, write each document yourself under its own path. The Python SDK method for this is `client.beta.memory_stores.memories.create`:

```python
store = client.beta.memory_stores.create(
    name="Project Conventions",
    description="Conventions the team follows on this project.",
)
client.beta.memory_stores.memories.create(
    store.id,
    path="/date_conventions.md",
    content="Dates are ISO-8601.",
)
```